**Both fallback credit retry forms fail. What now?**

*I tried resending the original body with the token, then appending the refusal's partial response. The Claude API rejected each one.*

Throw the token away. In the fallback credit beta (`fallback-credit-2026-07-01`), one combination makes a token unredeemable: server tools ran, and the request also set an output format or forced a tool. Server tool use requires continuing the partial response, while the format or forced tool rules that form out.

You can retry with no token, but that has a price. The server tools execute a second time and are billed a second time. For that reason, surface either the cost or the error to your caller.